**`id` or `user_id` after removing someone?**

*My code has always read `id` from the response when we remove an organization member with the Claude API. I noticed there's a `user_id` too. I assume `id` is still the main one?*

It's the other way around: `id` is deprecated in the response of the beta Remove User endpoint (`DELETE /v1/organizations/users/{user_id}`), and `user_id` is the field your code should read. Switching won't change what you get, because `id`, which holds the ID of the User, always carries the same value as `user_id`:

```json
{
  "id": "user_01WxYzAbCdEfGhJkMnPqRsTu",
  "type": "user_deleted",
  "user_id": "user_01WxYzAbCdEfGhJkMnPqRsTu"
}
```

Update the lookup from `id` to `user_id` wherever you handle this response.